**Q: Longtime vim user here, and my fingers hit `jj` to leave insert mode without asking my brain first. Can Claude Code's vim mode handle that? And what about `s` and `S`?**

Both are covered. Claude Code 2.1.208 added the `vimInsertModeRemaps` setting, which maps two-key insert-mode sequences such as `jj` to Escape in vim mode. As for the substitute commands, Claude Code 2.1.211 changed Vim mode `s` (substitute character) and `S` (substitute line) to work in NORMAL mode, matching vim's behavior. The remap setting needs 2.1.208 or later, and the NORMAL mode substitutes need 2.1.211 or later, so version 2.1.211 gives you the two together.